The `/claim-chart` skill in the `litigation-legal` plugin of Anthropic's claude-for-legal repository presents itself as the step that follows `ip-legal:infringement-triage` run in patent mode. Infringement triage produces a first-pass flag list. The claim chart is the full chart that comes after it, mapping the elements of an asserted patent claim against the target with every cell pin-cited.